# Pull request description: subscribe to webhooks for unattended agents

**Summary.** This change adds a webhook endpoint for our Claude Managed Agents workspace so that problems in overnight jobs reach us without polling.

**Why.** Sessions are long-running interactions. Most real-time traffic with a session travels over its SSE (server-sent events) stream, and we keep using the stream for that. Webhooks complement it by announcing major state changes.

**Events added**

| Event | What it tells us |
| --- | --- |
| `vault_credential.refresh_failed` | An `mcp_oauth` credential in a vault can't be refreshed, because the refresh token is invalid or the OAuth server returned an irrecoverable error |
| `deployment.paused` | A scheduled deployment was paused, by request or automatically |
| `deployment.unpaused` | The deployment's schedule resumed |
| `deployment.updated` | Deployment properties changed, for example the schedule |

We are leaving out `deployment.created`, `deployment.archived` and `deployment.deleted` for now. An endpoint only receives the event types it subscribes to.

**Note for reviewers on pauses.** An automatic pause follows a scheduled run that failed with an unrecoverable error. An archived subagent and an archived environment are examples. Rate limits and other recoverable failures do not pause a deployment, so `deployment.paused` will not alert us to them.

**Status and data handling.** The feature is in beta on both the Claude API and Claude Platform on AWS, and its beta header is `managed-agents-2026-04-01`. It is not eligible for zero data retention (ZDR), with one exception: self-hosted Managed Agents under Legacy ZDR. Sessions are stateful resources, and their transcripts remain until someone deletes them.